Halfway through adopting a Slack channel into Terraform, a developer at a greenhouse-automation startup has written this and wonders who produces the matching resource block with Claude's current settings:

```hcl
import {
  to = anthropic_beta_claude_tag_slack_channel.growers
  id = "slch_011CZkZmRt4vNq8sHbYw2KdX"
}
```

Terraform produces it. The `slch_` value is the channel's Claude Tag ID, and one command writes a resource block with the stored settings into the named file:

```bash
terraform plan -generate-config-out=channel.tf
```

The developer opens `channel.tf`, reviews the generated settings, and runs `terraform apply`. After that, the `import` block can be deleted.

The same steps work for a workspace, imported with an `anthropic_beta_claude_tag_slack_workspace` address and its `slws_` ID. Both resource types come from Anthropic's Terraform provider and rely on the Claude Tag API, a beta limited to Claude Enterprise organizations.